A meal-planning agent keeps missing its prompt cache, and the developer has started dumping full request bodies to disk to compare them by eye.

Cache diagnostics on the Claude API finds the divergence without payload logging, on platforms that offer it. Include a `diagnostics` object on every request. On the first request, it carries:

```
previous_message_id: null
```

On each later request, set `previous_message_id` to the `id` of the previous response. The response then contains its own `diagnostics` object, which names where the two requests diverged. That location points to the cache-breaker, the change that stopped the prefix from matching. The current request and response shape is at `https://platform.claude.com/docs/en/build-with-claude/cache-diagnostics.md`. On platforms without cache diagnostics, the developer's method of diffing request payloads remains the fallback.